**Reading and changing: two kinds of work in Subtotal: For Brands**

Subtotal: For Brands, a plugin that brings Subtotal's retail purchase data into Claude, both answers questions and changes a brand's account. Its listing describes the two differently.

| | Queries | Account changes |
|---|---|---|
| Effect | Read-only | Change the account |
| Stated controls | Limits on rows, response size and run time | Marked as write actions; marked as destructive when they remove or overwrite something |

The listing adds that every answer is scoped to the user's own team's data and access settings.

The tool names can be sorted by their leading verb. Besides `ask`, the plugin includes these "get" and "list" tools:

- `get_account`, `get_connection`, `get_connection_activity`, `get_data_model`, `get_flow`
- `get_metric`, `get_product`, `get_purchase`, `get_retailers`, `get_usage`
- `list_connection_purchases`, `list_connections`, `list_flow_actions`, `list_flow_activity`

A second group begins with "create", "delete", "disconnect" or "invite":

- `create_flow`, `create_link_token`, `create_product_group`, `create_webhook`
- `delete_product_group`, `delete_simulated_connection`, `delete_webhook`
- `disconnect_connection`, `invite_team_member`

The two labels answer separate questions. "Write action" tells a user that the tool alters the account, while "destructive" signals that something will be removed or overwritten. Queries, being read-only, leave the account as it was.